**Q: Doesn't the finance part of the claude-cookbooks `strategic-brief` command just ask for a price tag?**

It asks for more than cost. The `strategic-brief` slash command in the Claude Agent SDK chief of staff example, from Anthropic's claude-cookbooks repository, routes its Financial Analysis part through the `financial-analyst` subagent (a helper agent that handles delegated work) and lists four items:

```markdown
## Financial Analysis (via financial-analyst)
- Cost/investment required
- ROI and payback period
- Impact on runway and burn rate
- Financial risks and mitigation
```

The cost or investment needed is only the first item. The analysis should also give return on investment (ROI) and the payback period, the effect on runway (how long the cash lasts) and burn rate (how fast it is spent), and the financial risks together with ways to mitigate them.